# Which Claude Tag pairing code to use on Enterprise Grid

A pairing links Slack to a Claude organization so that `@Claude` can run there. On Slack Enterprise Grid, a Slack Org Owner or Org Admin requests pairing codes by sending `@Claude connect`, and no other text, in a channel of any workspace in the Grid. Claude answers with two codes, distinguished by prefix.

| Code begins with | What it pairs |
|---|---|
| `enterprise_` | Every workspace in the Grid that isn't already paired on its own |
| `workspace_` | Only the workspace in which `@Claude connect` was sent |

**Choose `enterprise_` for direct messages across the Grid.** Claude handles a one-to-one direct message according to how the sender's home workspace is paired. The Grid-wide pairing is therefore the only one that covers DMs from all of the Grid's workspaces.

**Choose `workspace_` to pair a single workspace.**

## Where the `enterprise_` code goes

- *While setting up Claude Tag:* use the **Paste the pairing code** field on the setup page.
- *Once setup is done:* on the **Slack** page, click **Connect new** under **Connected workspaces** and paste the code into the dialog. When a workspace you already paired belongs to a Grid that is still unpaired, the list includes an **Enterprise Grid** row marked **Not connected**. Clicking **Connect** there brings up the same dialog.

## Workspaces that are already paired

There is no need to disconnect them before pairing the Grid, and you should leave them connected. Their pairings continue and their Claude data is kept. After pairing, the Grid is listed under **Connected workspaces**, and its **Status** column reads **Enterprise Grid** and **Active**.